Ranking text chunks by keyword starts with splitting the user's question into separate terms, which is called tokenizing. Each term is then counted across all documents, and the terms used less frequently receive higher importance scores. Finally, documents are scored by locating the chunks with more instances of those higher-weighted terms. This four-step sequence of tokenizing, counting, weighting and scoring is how the Claude Academy course "Claude with Amazon Bedrock" explains BM25 (Best Match 25), a popular lexical search algorithm for retrieval-augmented generation (RAG) pipelines.